`allowedWorkspaceFolders` on SSH hosts changed in Claude Desktop v18.19841.1 (2026-12-01) in a way that affected symbolic links. A folder in the list that is a symbolic link could stop working after the update. In that case, the administrator checks where the link leads and lists the project folders at that location in `allowedWorkspaceFolders`.